**My script got a 200 back from the Claude API's telemetry destination test, so delivery works, right?**

Not necessarily. `POST /v1/organizations/telemetry_destinations/{destination_id}/test` returns HTTP 200 whether or not the destination answered the test span with a 2xx status. A 200 on its own tells you nothing about whether the span was delivered.

The outcome is in the body, in `result.type`, which is either `success` or `failure`. Have your script branch on that field instead of on the status code. A delivered span produces this body:

```json
{
  "result": {
    "type": "success"
  },
  "type": "telemetry_destination_test"
}
```

When `result.type` is `failure`, the `error` string inside `result` gives the reason.